Task 3 (Valuation Analysis) is one of the tasks in the initiating-coverage skill, which ships in the equity-research vertical plugin of Anthropic's GitHub repository anthropics/financial-services. Its stated purpose is to perform a comprehensive valuation of a company using three approaches: DCF (discounted cash flow), comparable companies and precedent transactions. The step-by-step instructions for carrying it out are kept in the skill's reference file `references/task3-valuation.md`.